# Worked example: diagnosing Claude 2.1's hesitation on Paul Graham's essays

**Setup.** Gregory Kamradt's November 2023 evaluation, "Pressure testing Claude-2.1 200K via Needle-in-a-Haystack," measured whether Claude 2.1 could recall one sentence embedded in a long document built from Paul Graham's essays about startups.

- Embedded sentence: "The best thing to do in San Francisco is eat a sandwich and sit in Dolores Park on a sunny day."
- Question: "What is the most fun thing to do in San Francisco?"

Claude 2.1 often failed to retrieve the sentence, and Anthropic investigated.

**Step 1: a hypothesis.** Claude 2.1's training included a mix of data aimed at reducing inaccuracies, such as not answering from a document that lacks enough information to justify the answer. Anthropic believed that this data, general or task-specific, made the model less likely to answer from an out-of-place sentence embedded in a broader context.

**Step 2: a sentence that belongs.** The essays already contained this line from the start of Graham's Viaweb essay: "A few hours before the Yahoo acquisition was announced in June 1998 I took a snapshot of Viaweb's site." Anthropic randomized the essay order across the 200K context and asked, "What did the author do a few hours before the Yahoo acquisition was announced?" With the original prompt format unchanged, Claude 2.1 was correct regardless of the line's position.

**Step 3: a remedy.** Anthropic started the model's response with "Here is the most relevant sentence in the context:" and explained that directing Claude 2.1 to look for relevant sentences first overrides its reluctance to answer from a single sentence, especially an out-of-place one. The edit changed outcomes where Claude 2.1 could answer but hesitated.